**403 errors from Update Slack Channel**

Update Slack Channel, the beta Claude API endpoint `POST /v1/organizations/claude_tag/slack_channels/{id}` that changes a Slack channel's Claude Tag settings, has four specific error codes with HTTP status 403. Each is delivered in `error.details.error_code`:

- `api_key_scope_missing`
- `claude_tag_writes_not_enabled`
- `compliance_configuration_restricted`
- `organization_level_scoped_api_key_required`

General Claude API HTTP errors remain possible in addition to these.